# Questions administrators ask about enforcing hooks in Claude Desktop on 3P

**Can a user disable the hook I deployed?**
Not if it came through Claude Code managed settings, because a user's `disableAllHooks` setting doesn't stop those hooks. A hook (logic run at a set point in a session) can be delivered to everyone by managed settings or by a plugin, and both run in tasks, chats, and local Code sessions. Managed settings are the route for hooks that users must not turn off or change.

**What else keeps the hook intact?**
Its definition belongs under the `hooks` key of the managed settings. Its scripts belong on the device, somewhere users can't change them.

**Can I just drop a new managed settings file on each device?**
Follow the procedure for adding a key to Claude Code managed settings instead. New managed settings can replace Claude Desktop's policy, and that includes the sandbox.

**I set `disableAllHooks` in the device's managed settings to stop users' hooks. Why did mine stop?**
At that level the key turns off your managed hooks along with plugin hooks. Turning off only user hooks keeps yours: set `allowManagedHooksOnly` to `true` in the managed settings, and hooks under the `hooks` key keep running. It also stops the hooks of plugins that Claude Desktop delivers.

**If my `UserPromptSubmit` hook blocks a prompt, does the text stay on the device?**
Not when it is the session's first message. The block ends that turn and displays your reason to the user, but Claude Desktop sends the first message to your inference provider in a separate request that generates the session's title. The title request has no tools and bypasses hooks.